An administrator at a media company has been pasting a token into a script by hand each time he checks for flagged-message cases from Anthropic. His company uses Claude on Google Cloud (Anthropic managed), where a curl call to List Review Cases, a beta Claude API endpoint, authenticates with a Google access token. The command can fetch that token itself. Shell substitution runs `gcloud auth application-default print-access-token` and places its output after `Bearer`:

```bash
curl https://claude.googleapis.com/v1/projects/$ANTHROPIC_GOOGLE_CLOUD_PROJECT/locations/global/claudeOrganization/invoke/v1/compliance/review/cases \
    -H 'anthropic-version: 2026-10-21' \
    -H "Authorization: Bearer $(gcloud auth application-default print-access-token)"
```

The header has the same `Authorization: Bearer` form as the direct Claude API call, but the value differs. The direct call sends `$ANTHROPIC_API_KEY`, and the Google Cloud call sends the token that `gcloud` prints.